# Decision Guide: Which Status Does a Filing Get?

Every filing in the tracker kept by the entity-compliance skill (corporate-legal plugin, Anthropic's claude-for-legal repository) has a `status` field with one of four values. The same record holds the filing's `type`, its `due_date` in YYYY-MM-DD form, its `due_basis` (fixed date, anniversary month or other), `last_filed`, `last_fee`, `confirmed_good_standing` and `notes`. The questions below lead to the right value.

**Is there confirmed information about the filing?** During initialisation the skill has Claude ask first for the registered agent's current compliance report, which it ranks as the most authoritative source, and then, if there is none, for what the user knows. Anything the user does not know makes the entry `unknown`, meaning that there is no information and manual confirmation is needed. Dates are not to be supplied from a cached reference, and the user follows up with the registered agent or Secretary of State.

**Is the deadline anniversary-based?** Such a deadline is calculated from the entity's `formation_date` in the tracker. When that field is null, the status is set to `unknown` and flagged for confirmation.

**Has the due date passed with no filed date recorded?** The filing is `overdue`.

**Does the due date fall within 90 days?** The filing is `due_soon`.

**Has it been filed for the current period, with nothing due within 90 days?** The filing is `current`. Both conditions are part of the definition.

| Value | Meaning |
|---|---|
| `current` | Filed for the current period, nothing due within 90 days |
| `due_soon` | Due within 90 days |
| `overdue` | Past the due date, no filed date recorded |
| `unknown` | No information; needs manual confirmation |